**The first call got more expensive**

Lena, who maintains a warehouse inventory assistant, changed her Claude API requests to reuse the long system prompt. She sent one test message, saw a higher cost than before, and nearly reverted the change.

That result is normal for prompt caching. The first call writes the prefix to the cache and pays a small premium; later calls read it back cheaply. The Claude Cookbook's cost optimization guide (August 9, 2026) showed this on Opus with a prefix of about 13K tokens and two follow-up questions:

| | Call 1 | Call 2 | Total |
|---|---|---|---|
| No caching | $0.0659 | $0.0688 | $0.1347 |
| Auto caching | $0.0822 | $0.0088 | $0.0910 |

Auto caching, turned on with top-level `cache_control={"type": "ephemeral"}`, came out 32% cheaper over two calls. Lena should compare totals across at least two calls with an unchanged prefix. Her numbers may differ, since the price of a cache read depends on the model.